Picture an operator who adds a key to the settings file exactly as the self-hosted Claude Managed Agents documentation prints it, restarts, and sees the server turn the setting down. When a documented setting is rejected like this, the prescribed remedy is to upgrade the server. On Docker Compose, remember that an upgrade replaces `docker-compose.yml`, so credential edits made in that file have to be repeated.